**Q: Why do so many Claude Code errors contain HTTP-looking numbers like 500, 529 or 429?**

Claude Code gets its model responses by calling the Claude API, so most of its runtime errors correspond to an underlying API error code. That is where the numbers in messages such as `API Error: 500 Internal server error` or `Request rejected (429)` come from.

Two references divide the explanation. The Claude Code error reference describes what an error means inside Claude Code and how to recover from it. If you want the raw definition of an HTTP status code, look in the Claude Platform error reference.